**`.claude/agents/financial-analyst.md`: a subagent definition**

`.claude/agents/financial-analyst.md` is the file that defines the financial-analyst subagent in the Claude Cookbook's chief of staff agent, a Python project built on the Claude Agent SDK. A subagent is an agent that the main agent delegates work to through the Agent tool. Its markdown file has two parts: frontmatter with three fields (name, description and tools) and the subagent's system prompt. The description helps the main agent know when to invoke that subagent. Every other subagent gets a markdown file of its own in `.claude/agents/`.